**Turning web access on or off for a Managed Agent**

Whether an agent should reach the web depends on its job: a research agent needs it, and other agents should have it switched off. When creating a Managed Agent (beta) with `ant beta:agents create`, from Anthropic's CLI for the Claude API, that choice lives in the `--tool` value for `agent_toolset_20260401`, in the `web_fetch` and `web_search` configs.

```sh
# research agent: web on
--tool '{type: agent_toolset_20260401, default_config: {permission_policy: {type: auto}}, configs: [{name: web_fetch, enabled: true}, {name: web_search, enabled: true}]}'

# no web needed: both off
--tool '{type: agent_toolset_20260401, default_config: {permission_policy: {type: auto}}, configs: [{name: web_fetch, enabled: false}, {name: web_search, enabled: false}]}'
```